**Commands in Claude Code that come from a server**

Some commands in a Claude Code session are neither built in nor bundled skills. A server set up for your project, for example through `/mcp`, can supply them as well. When an MCP server exposes a prompt, Claude Code presents that prompt as a command. Commands that originate this way are known as MCP prompts.